# Questions and answers: when Claude project tag data looks out of date

These answers cover the project tag endpoints of the Claude Admin API, a beta feature with the header `ce-project-tags-2026-10-09`. A project tag is a value that a Claude project has for one of the organization's tag keys.

**An owner switched a tag key from Predefined values only to Any value. Was its list of values deleted?**
No. The key holds on to its list, but the Admin API stops returning it.

**After that switch, can a project take a value that was archived on the list?**
Values archived on the list stay refused, even though your code can't see the list.

**Can my script save `allow_any_value` and reuse it tomorrow?**
It shouldn't. An owner can switch the setting whenever they choose, so a value stored between runs may be stale. List the keys at the start of each run instead:

```
GET https://api.anthropic.com/v1/organizations/apps/project_tag_keys
```

**May I tidy project IDs before sending them, for example by changing their case?**
Leave them alone. Treat a project ID as an opaque string and send exactly what you have.

**I changed a project's tag this morning. Why does a report show this afternoon's usage under the old value?**
Tag changes can take some hours to reach reports. During that time, usage that happened after the change can be listed under the previous value.

**Some recent usage appears under no value at all. Is that the same delay?**
It can be. Usage under no value is the other form the delay takes. Reports usually correct both cases within 1 or 2 days.